**Action failures that leave no log entry**

A one-click action in the email-agent demo (anthropics/claude-agent-sdk-demos, Actions Specification v2) can fail without adding a line to the JSONL execution log. This happens with the result `{ success: false, message: "Action instance not found" }`, returned for an unknown instance ID, and with `{ success: false, message: 'Template "<templateId>" not found' }`, returned when the instance points to a template that is missing. The returned message is the place to look in those cases, because the TypeScript method `ActionsManager.executeAction()` exits with them before it reaches its logging code.